The platform lead at an online furniture retailer wants to run a customer-order agent from a deployment that her own team operates, on Kubernetes or Docker Compose. She doesn't yet know how her company gets permission to run Claude's agent service that way.

The product she is looking for is self-hosted Claude Managed Agents, and access is by request. She contacts her company's Anthropic account team and asks for it.

It's worth checking first whether she already belongs to a Claude Console organization that has access. If she does, she signs in to the Claude Console at https://platform.claude.com and switches to that organization. If none of her organizations has access, the Anthropic account team is the route for requesting it.